A frontend team lead spends an afternoon checking her repository's Claude Code config for typos. The package host she allowed is still unreachable from Claude's shell commands, and nothing told her that the entry was skipped.

Her file may be fine. Claude Code v2.1.285 or later ignores some repository entries that loosen Bash sandboxing, such as `allowedDomains` list entries, when the organization's managed settings set `sandbox.enabled` to `true` and either `sandbox.network.allowManagedDomainsOnly` is `true` or `sandbox.allowUnsandboxedCommands` is `false`. Developers might see no notice when that happens.

The fix is to move the entry out of `.claude/settings.json` and into managed settings. She asks her administrator, who adds the host there:

```json
{
  "sandbox": {
    "network": { "allowedDomains": ["packages.example.com"] }
  }
}
```